Letting an AI coding agent lead development, while people stay in the loop to review code and set strategy, was the practice at 47% of enterprises. Mid-market companies and startups and SMBs each came in at 39%, and the overall share was 42%. According to the 2026 State of AI Agents Report, where Anthropic published these results, the finding points to a meaningful change in engineering team structure and in the way code is written.